Ravi, a cloud engineer at a furniture retailer, points one of a team area's data destinations on the Claude platform at his company's own storage. The request bounces with a 400, although each setting looks valid taken alone.

The response from the beta Workspaces API on the Claude platform carries `error_code: "human_review_on_with_external_storage"`. This HTTP 400 error is returned when a request would leave a Workspace with both of these at once:

- `inference_data_privacy.safeguards_storage` set to External Storage
- `inference_data_privacy.human_review` enabled

The pairing is refused because Anthropic doesn't offer human review of data in a customer's own storage. What counts is the state that the request would leave the Workspace in. Ravi's request touched only the storage setting, but human review was already enabled on that Workspace, so the result would have been the disallowed combination.